Late in the week, a junior banker is handed an assignment with many stages: gather the numbers, build the model, and deliver a formatted presentation. He would like software that carries the whole job through, since answering one question at a time covers only a piece of it.

Rogo, an AI platform for finance, built Felix for this kind of work. Felix is Rogo's agent orchestrator for end-to-end financial workflows. Strib Walker, Rogo's Head of Product, told Anthropic that Felix takes on the multi-step assignments that define work in finance: building decks, financial models, and documents from start to finish "with the structure, formatting, and rigor the work demands." Anthropic models are available through Felix. Claude is not the only model involved, because Walker described it as one of several frontier models that Rogo draws on inside Felix.